**There's a `signature` value next to Claude's thinking text in my Bedrock response. What is it for, and can I tidy up the thinking before sending it back in the next turn?**

No, the thinking text cannot be modified. In Claude extended thinking responses on Amazon Bedrock, `reasoningText` holds two fields side by side: `text`, which is the thinking itself, and `signature`, a cryptographic signature attached to that reasoning.

When you include Claude's previous reasoning in a follow-up conversation, the signature verifies that the content hasn't been tampered with. This exists to prevent potential safety issues that could come from altered reasoning text. If you want earlier reasoning to carry into the next turn, send it back unchanged.